**Why one answer took more than 52,000 input tokens**

A reply of 992 output tokens needed 52,533 input tokens, for a total of 53,525, when `claude-sonnet-4-6` wrote its last message in an expense-analysis run on the Claude API. Unfiltered expense records explain the gap: the tools had returned them, and they sat in the context window when the model answered. These figures cover only the closing response of the Python agent that used regular tool calling, meaning round trips through the model without code to filter results. That agent served as the baseline in the Claude Cookbook's Programmatic Tool Calling guide of November 24, 2025.